**We're moving a channel onto our self-hosted runner pool. Will Claude Tag's read-only mode stop us from changing the environment by hand?**

That particular move is permitted. Read-only mode makes claude.ai and Slack refuse manual changes to the environment setting, `environment_id`, with a single exception: changes that start or stop the use of a self-hosted runner pool. Putting the channel on the pool qualifies, and so does taking it off later.

Every other manual change to `environment_id` is refused, for organization owners as well. If you also set the environment through the Claude Tag API (beta, Claude Enterprise organizations only), an allowed manual change made afterward can replace your value, since the later change wins.